**Everything arrives at the end: checking a Claude Sonnet 5.5 prompt**

When a reviewer gets no word from Claude Sonnet 5.5 until the final answer, inspect the prompt for wording that holds updates back. "Hold all findings for the final response" is a typical example and should be deleted. After that, state in the system prompt when you want to hear from the model. You might ask it to say what it's about to do before it calls its first tool and to close with a brief recap. The model complies with such requests, whose benefit is greatest in human-in-the-loop work.